The Claude marketplace listing for Numbers Game – Square, a plugin that books clients' Square sales into QuickBooks Online or Xero, describes what data Numbers Game holds. According to the listing, Numbers Game does not store Square customers, orders or payments. Those are read when the user asks and passed to Claude. Numbers Game keeps only the accounting firm's setup and a record of what was booked, so that nothing is booked twice.